An analyst tool for a renewable-energy newsletter pulls numbers out of dense market charts using Claude Sonnet 5.5. When readings came back wrong, the developer pushed effort, the control for how much the model thinks, all the way to `max`. The bill climbed, and the developer wants a cheaper route to accuracy.

For charts, tools are the stronger lever. Giving Claude Sonnet 5.5 a way to crop, zoom, or run code on the image helps more than raising effort does. In testing, the model with tools at `high` effort read charts more accurately than it did without tools at `max` effort, at a fraction of the cost.

The developer can add an image tool and drop to `high`. A working definition is in the crop tool recipe at https://platform.claude.com/cookbook/multimodal-crop-tool.